**Name or ID: how to refer to a tag key when labeling a project**

A tag key, the category in a Claude Enterprise project tag, has both a name (`team`) and an ID that starts with `tkey_`. When you label a claude.ai project, you send the name. The request below changes `team` only, and the project's `cost_code` stays untouched because the request doesn't mention it. The same beta Admin API method, `projects.tags.update` in the Python SDK, also sets new tags and removes existing ones.

```python
client = anthropic.Anthropic()

client.beta.organization.apps.projects.tags.update(
    "claude_proj_01KGp4eZNug9ri4kE35RSppq",
    tags={"team": "legal"},
)
```